Some organizations in regulated industries need FedRAMP High, or need AWS to be their only data processor. Claude Platform on AWS is not the choice for them, since Anthropic operates it and processes its inference data. The recommended offering in those two cases is operated by AWS, wholly on infrastructure that AWS controls: Claude in Amazon Bedrock.